A cluster administrator who uses Nomad sees that some machines started for Claude Code sessions never come online. He drafts extra logic that submits a second workload whenever the first one stays silent.

That logic breaks the contract for the `spawn-runner` hook in Claude Code self-hosted environments (public beta on Team and Enterprise plans). The orchestrator runs this hook once per spawn request, and each request has a unique `CLAUDE_RUNNER_ORDER_ID`. One order ID means at most one created workload, so the hook must not retry the workload.

Anthropic already covers the failure he is worried about. If the runner never registers, Anthropic re-requests the spawn with a fresh order ID after `--expected-spawn-seconds`. He deletes the resubmission code and sets that flag to at least his p99 time from spawn request to runner registration, since the work order expires with that lease.